The `client-intake` skill belongs to Legal Clinic, a plugin in the Claude marketplace, and it runs structured intake. It uses practice-area templates and provides cross-area issue spotting, conflict flags and triage classification. Its output is a formatted case summary, which the student analyzes and the professor reviews.